# Worked Example: Revising a Claude Motion Animation at an Enterprise Organization

This hypothetical case follows an analyst at a company that uses Claude on an Enterprise plan. It involves Claude Motion, which Anthropic's Claude changelog lists under Claude's Artifacts feature and which animates charts, text, shapes, and images that belong to the user.

**Step 1: Is Claude Motion on?** Suppose the company is an eligible organization and has never chosen a setting for Claude Motion. The Claude changelog says that, for eligible Enterprise organizations in that position, Claude Motion turns on by default on January 6. The company matches the description, so the default applies to it on that date. Had the company already picked a setting, it would not be among the organizations that the default addresses.

**Step 2: Making the animation.** The analyst has a sales chart and a headline. Both are supported kinds of content, a chart and text, so Claude Motion can animate them. Claude produces the animation by writing it as code.

**Step 3: Revising it.** A reviewer asks for three changes:

| Request | Kind of edit |
|---|---|
| Reword the headline | Word |
| Correct one figure on the chart | Number |
| Have the headline appear later | Timing |

All three requests can be met, since a Claude Motion animation is code in which any word, number, or timing is open to editing.